A dependency-upgrade bot built on the Claude API opens pull requests, and its eval already confirms with code that tests pass and the diff applies cleanly. Reviewers still complain: some patches touch far more lines than needed, and the descriptions are vague. The team wonders whether to replace the scripts with a model that rates everything.

The scripts should stay. For agents that act on an environment, programmatic checks of the end state (what the agent left in its workspace) do the main grading. An LLM judge, a model that scores outputs, is layered on top only for taste dimensions that a check can't see: readability, minimality of the diff, or quality of the PR description.

That judge can work from a rubric, or it can be pairwise, comparing two outputs against each other. Whether tests pass remains a question for code.